`anthropic-org-<ORGANIZATION_UUID>` is the organization label that lets a Google Cloud KMS key you already have act as a customer-managed encryption key (CMEK) for Claude. Give the label the value `true`, and write your Anthropic organization ID (the UUID without the `org_` prefix) in lowercase. Verification fails for a key that lacks the label with that value. With the label in place, move on to granting access on the key to Anthropic's service account:

```text
anthropic-cmek-client-us@gcp-anthropic-cmek-clients.iam.gserviceaccount.com
```

Use only this address, never one that arrives by email or chat.